**Undoing a plugin rollback**

Rolling an uploaded plugin or skill back to an earlier version in Claude **Organization settings** loses no versions: the whole list remains, including those newer than the one reverted to. An Owner of the Team or Enterprise organization can therefore return members to a later version afterward. The step is to open that newer version's menu and select **Make this the current version**.